During an outage, a product director asked in the incident channel how bad things were and requested a number, something like "80% sure this is major."

The `incident-investigate` skill in Anthropic's claude-tag-oncall plugin tells Claude to answer differently. Severity is stated as a guess, worded in the organization's own terms, and paired with the one fact that would move it up or down. Claude is told not to attach a confidence scale or a percentage to it. Certainty has its own vocabulary in the skill's finding format (confirmed, probable, possible, unlikely, ruled out), and those words describe only the cause. So the skill's form of answer for the director is a level in his company's language plus the single observation, such as whether the failure is growing, that would change it.